**Breaking a long stretch of tool calls with no commentary**

During a code-migration job, an agent built on the Claude API might call one tool after another while the person supervising it sees no text at all. The application has a way to step in: it can ask Claude to give an update on its progress. That request travels as a system message limited in scope to a turn, which Claude Platform calls a turn-scoped system message. A worked version appears among Anthropic's thinking examples.